**Anatomy of a `not_found_error`**

A `not_found_error` comes back with HTTP 404 when the Claude API cannot locate the requested resource. Look at the request URL: confirm the endpoint path, then confirm each resource ID in it. The JSON body looks like this:

```json
{
  "type": "error",
  "error": {
    "type": "not_found_error",
    "message": "The requested resource could not be found."
  },
  "request_id": "req_011CSHoEeqs5C35K2UUqR7Fy"
}
```